**Deciding whether an organization needs a BAA for Claude**

One question settles whether an organization needs a HIPAA-ready product: will it process protected health information (PHI) through Claude? If the answer is yes, it needs a Business Associate Agreement (BAA). Anthropic supplies that agreement, along with functionality and safeguards meant to support HIPAA compliance requirements, in the HIPAA-ready offering, which is limited to Claude Enterprise plans.